**`match.methods` in Update Bundle Domain**

`match.methods` sets the HTTP methods covered by a Claude Tag Bundle Domain, a Bundle's network rule, in the Claude API's beta Update Bundle Domain request. The accepted values are `"GET"`, `"HEAD"`, `"POST"`, `"PUT"`, `"PATCH"`, `"DELETE"`, and `"OPTIONS"`, sent as the whole list. The field also accepts null, which covers every method, `POST` and `DELETE` included.

```json
{"match": {"methods": ["GET", "HEAD", "OPTIONS"]}}
```